Every night an operations engineer's server restarts, and each morning her purchasing agent has forgotten yesterday's conversation. A disk-backed session in the Claude Agent SDK for Python fixes this. Every run produces a `session_id` on its `ResultMessage`, the last event from `receive_response()`. She stores that value and passes it as `resume` on the next run.

```python
# First run
messages = [m async for m in client.receive_response()]
session_id = messages[-1].session_id  # store this

# After the restart
options = ClaudeAgentOptions(
    resume=session_id,
    setting_sources=[],
    permission_mode="default",
)
```

In the first run, `client` is an open `ClaudeSDKClient`; the second options object also takes the agent's other settings. The transcript lives on the local filesystem, not on Anthropic's servers. It is therefore durable across restarts but not across machines, which matters if she later moves the agent to a different host.